**Q: How do I opt in to an Anthropic API beta feature from the Python Claude Agent SDK? I'm interested in the extended context window one.**

Use the `betas` option. Version 0.1.12 of the Python Claude Agent SDK added `betas` to `ClaudeAgentOptions` for enabling Anthropic API beta features. At that version, the value it supported was `"context-1m-2025-08-07"`, which enabled an extended context window.

The string has to match exactly, including the date suffix. Keep in mind that this identifier names a beta feature, and that it reflects what the option supported when 0.1.12 shipped. SDK versions earlier than 0.1.12 have no `betas` option, so upgrade if yours is older.